**A failed run can block the next deployment sync**

Nobody has to press pause for a Claude Managed Agents deployment to end up paused, since the server may pause it after a run fails. Any change of paused state since the last apply, in either direction, makes `ant apply` refuse the deployment in Anthropic CLI 2.18.0 and later. First confirm that no one else altered the resources, repeating that check on each occasion. With the check done and the user's go-ahead given, the apply proceeds using `--force`.